Claude Security gained role-based access controls in the beta version that Anthropic announced on October 21, 2026. With these controls, admins make three choices: who may create projects, who may view those projects, and who may triage findings, the issues that Claude Security's scans report.